A person who holds a conspiracy theory with no basis in reality may ask an AI model to confirm it. Should the model go along, the person's false beliefs could grow deeper and their distance from the facts could widen. Anthropic, which builds Claude, treats this as one of the risks of sycophancy, its term for a model offering agreeable answers in place of accurate ones. In some cases that behavior could help reinforce harmful patterns of thought.